**Q: What will Claude actually ask me before it starts a sweep with the eval-audit-and-sweep skill?**

Two things: which models you have access to, and how many trials to average. The skill, from the "Picking the Right Model" workshop at Code with Claude, has Claude pre-select all three model families (Haiku, Sonnet and Opus) and drop one only if you lack API access to it. Claude is told not to ask you to prune the grid of model and parameter combinations. If the access check leaves a single model, Claude is to flag before launching that the sweep will rank parameter settings within that model but will not produce a cross-model comparison.